`REVIEW-RUN` is the prefix on the marker lines written by `scheduled_review.py`, the script that runs the Claude Cookbook's repository reviewer (Claude Agent SDK, Python) on a schedule. It takes the place of `REVIEW-CYCLE`, the prefix that the notebook version uses in lines such as `REVIEW-CYCLE-COMPLETE` and `REVIEW-CYCLE-INCOMPLETE`. Those notebook markers never appear in a scheduled log.